**Blocking labeled Microsoft 365 content from Claude Desktop**

*I listed some Microsoft Purview sensitivity labels in `sensitivityLabels` so Claude won't read that content. Does that list protect us on the hosted connector as well? This is Claude Desktop on third-party inference.*

It doesn't. `sensitivityLabels` belongs to the local Microsoft 365 connector, the one built into the desktop app, and names the labels that connector blocks. The remote connector, hosted by Anthropic, ignores that list. It follows the labels that a Claude Enterprise organization blocks for your tenant. Blocking therefore comes from two separate places, and a label listed for the local connector has no effect on content read through the remote one.